# Screen-share script: guiding a customer through Anthropic's Verification Portal

Account managers can read this aloud while an end customer opens an enrollment link, the URL that a platform built on Claude creates so that the customer can connect their user profile to their own Anthropic organization. The user profile is the record whose ID the platform sends with that customer's requests.

**At the first screen.** "You're now on `portal.anthropic.com`. Log in with your Anthropic account. If you have no account for the Claude Console or claude.ai, you can create one here."

*If they say they're already signed in elsewhere:* "The portal keeps its own login session, separate from the Claude Console and claude.ai."

*If they belong to several organizations:* "Pick the one that you want to link."

**At the card titled Link your partner profile.** "The portal shows the name of our Anthropic organization and your user profile's ID. Check the four details on the card: our platform, the profile ID, your organization and the time the invitation expires. **Link profile** accepts. **Skip for now** takes you into the portal without linking anything."

*If the screen reads Admin access needed:* "Your account isn't an admin or owner of this organization, so it can't link the profile. Switch to an organization where you hold one of those roles. Otherwise, an admin or owner of your Anthropic organization has to open the link."

**At the confirmation.** "**Profile linked** means the link succeeded. You stay in the portal, where you can view the programs available to your organization and apply for them."